**Briefing: reviewing markup together in the view-pdf skill**

Anthropic's GitHub repository anthropics/knowledge-work-plugins includes a pdf-viewer plugin whose view-pdf skill gives Claude access to a local PDF server. Documents render in a live viewer, and annotation, form filling and the placing of signatures or initials happen there with real-time visual feedback.

Ten annotation types are available, and they group by purpose.

- **Text markup:** `highlight` marks important text, `underline` emphasizes terms and `strikethrough` marks deletions. All three are placed with `rects`.
- **Written comments:** `note` is a sticky-note comment, and `freetext` is visible text on the page. Both take `x`, `y` and `content`.
- **Shapes:** `rectangle` boxes a region and `circle` circles one, each with `x`, `y`, `width` and `height`. `line` draws lines or arrows using `x1`, `y1`, `x2` and `y2`.
- **Labels:** `stamp` takes `x`, `y` and `label`, with optional `color` and `rotation`, for words such as APPROVED, DRAFT or CONFIDENTIAL.
- **Pictures:** `image` places signatures, initials and logos. A signature added this way is a visual image rather than a certified digital signature.

In the collaborative annotation workflow, the user approves markup before it is applied. The skill tells Claude to open the file with `display_pdf`, read the relevant pages with `get_text` and describe a proposed batch of annotations. Once the user agrees, Claude is to run `add_annotations` together with `get_screenshot`, show the outcome, ask for edits and repeat. The last instruction is a reminder to the user that the viewer toolbar offers a download of the annotated PDF.